**`always_ask` versus `always_allow`**

*Difference between these two? Does `always_allow` still screen out the dangerous stuff?*

It doesn't screen anything. These two Claude Managed Agents (beta) permission policies are fixed opposites. With `always_ask`, every tool call waits until you approve it. With `always_allow`, tool calls run with no check at all.

```python
{"type": "always_ask"}    # each call waits for your approval
{"type": "always_allow"}  # calls run without a check
```

Those Python values go in a toolset's `permission_policy` field. Neither policy weighs one call against another. If you want calls screened individually, that is the third policy, `auto`, under which the server determines whether to allow a call, deny it, or ask you. On an MCP server, reserve `always_allow` for one that you trust.